The Claude Tag API's endpoints sit under one path and are used with an experimental header. They are in beta for Claude Enterprise and manage Claude Tag settings on Slack channels and workspaces. The two identifiers, as announced on October 23, 2026, are these:

```
Path:   /v1/organizations/claude_tag/
Header: experimental-claude-tag-2026-10-21
```